**Path limits on scanned skills**

The path limit governs file paths in a skill that an MCP server serves to Claude and that Anthropic scans. A path may have up to 400 bytes and up to 10 segments, and the skill's own folder is included in those figures. Paths should use letters, digits, `.`, `-` and `_`. The limit applies to skills from directory connectors, and to skills from custom connectors in Enterprise organizations that have security scanning turned on.